**`--confine-repo-settings enforce`**

`--confine-repo-settings enforce` is the mode to start Claude Code self-hosted runners in when they send model requests to Amazon Bedrock or Google Cloud's Agent Platform (formerly Vertex AI). It refuses sessions on repositories whose committed settings it flags. Because of those refusals, run in the default `warn` mode first and clear what it logs before switching to `enforce`. Self-hosted environments, which run cloud sessions on your own infrastructure, are in public beta on Team and Enterprise plans.